An astronomy club's Ruby site produces its monthly sky guides by sending Claude all the write-ups at once. The volunteer who maintains it wants the next run to use a capability that is still in beta, and her first attempt put the opt-in inside each request's settings.

For beta features, Message Batches in the Claude Ruby SDK go through a different path. The call uses `client.beta.messages.batches` in place of `client.messages.batches`, and `betas:` is passed beside `requests:`:

```ruby
batch = client.beta.messages.batches.create(
  betas: betas, # the betas this batch needs
  requests: [{
    custom_id: "request-1",
    params: {
      model: :"claude-opus-5-6",
      max_tokens: 16000,
      messages: [{ role: "user", content: "Describe this month's meteor shower" }]
    }
  }]
)
```

So two edits are needed: `beta` added to the client path, and `betas:` moved out of `params` to sit at the same level as `requests:`.